Publishing the operations dashboard, step 3 of an overnight plant report, draws on three files: `shared/live-dashboard.md` covers the dashboard itself, `shared/contracts/pulse-day-record.md` defines the per-day record's fields and the gap rule, and `reference/operations-dashboard.md` describes the Today and Trend panels. Earlier, step 2 relies on the `daily-production-report` skill for OEE (overall equipment effectiveness), rankings and the reschedule scope boundary. Step 1 turns to `data-consolidate` for the join and its eight mismatch classes if the engine cannot run. This mapping of files to steps belongs to `morning-plant-pulse` in Anthropic's Claude for Manufacturing plugin.